**Q: We have a BAA with Anthropic. Could we get EFS through Bedrock or Google Cloud if Claude Platform says no?**

**A:** Not at present. With a Business Associate Agreement (BAA), Enterprise Frontier Safeguards (EFS, in beta) is not currently available on Amazon Bedrock or on Claude Models on Google Cloud (Google managed).

On Claude Platform, the test is whether an organization processes protected health information (PHI). Accepting the terms grants EFS access only to organizations that don't process PHI, and holding a BAA with Anthropic leaves that rule unchanged. One more case matters: a company with both a BAA and Legacy Zero Data Retention (ZDR) should use EFS in a new organization.